Six months after launch, a gym membership assistant gets a new requirement: a front-desk employee has to confirm before Claude cancels anyone's plan. The Go service already runs on the Claude API SDK's tool runner (`BetaToolRunner`, the beta helper that automates the tool use loop), and the team dreads rewriting it.

A manual loop, in which the app executes tools itself, is the usual choice when a tool call needs a person's approval first. Code that already uses the tool runner has another option: gate the approval in the tool's handler. The handler is the Go function passed as the third argument to `toolrunner.NewBetaToolFromJSONSchema`, after the tool's name and description. For the cancellation tool, that function asks the employee first and cancels the plan only on a yes. The runner and the assistant's other tools can stay as they are.